**Q: Sizing a column for the quoted snippet in Claude web search citations. Max length? Also, is `encrypted_index` worth storing?**

The snippet, `cited_text`, holds up to 150 characters of the cited content. It sits in each `web_search_result_location` citation that the Claude Messages API returns, next to `url`, `title` and `encrypted_index`.

Store `encrypted_index` if the conversation can continue. It is a reference that must be passed back in multi-turn conversations, so it belongs with the content blocks that you resend exactly as received.

For cost tracking, the fields `cited_text`, `title` and `url` on a web search citation do not count toward input or output token usage.